A real-estate startup runs several agents that keep notes about the same listings, and staff sometimes correct those notes by hand. The developer is sketching a merge script for the case where two parties touch one note.

Claude Managed Agents (beta) already defines that case for self-hosted sandboxes. The notes are memories in a memory store, which your worker process downloads as files and syncs. A conflict is a memory that changed both in the store and in the sandbox since the previous sync, and deleting a memory counts as changing it. For a store attached with `access: "read_write"`, the worker resolves the conflict at the next sync. If the store's memory changed, its version wins over a local edit or deletion. If it was deleted in the store but edited locally, the worker creates it again from the file.